Before upgrading an app that reads photographed circuit boards for repair technicians, its developer lists two worries about leaving Claude Opus 4.7: whether large photos must now be shrunk, and whether she can add a custom randomness setting.

At its May 28, 2026 release, Claude Opus 4.8 offered the same set of tools and platform features as Claude Opus 4.7, and it matched the older model on both points. High-resolution image input was supported up to 2,576 pixels on the long edge, so the app's photo sizing can stay as it is. Sampling parameters remained restricted: setting `temperature`, `top_p`, or `top_k` to a non-default value returned a 400 error on Claude Opus 4.8, just as on Claude Opus 4.7. The developer changes the model to `claude-opus-4-8` and keeps those three parameters at their defaults.